**Who writes the instructions to Claude**

When customers only press a button, choose from options, or hand over content, and the developer alone authors what Claude is told, the offering's instructions count as limited. Once customers can type requests themselves, the instructions count as open-ended, and a system prompt added by the product doesn't alter that. Claude Platform uses this distinction as the instruction half of deciding whether an offering is promptable (open-ended on both instructions and output) or non-promptable.